**Q: Setting up Anthropic's oncall-kit. I assume I should start with the harmless routines and leave anything that pages people for the end. Correct?**

Correct. The kit's `templates/routines.md` file, which holds the standing prompts a human pastes into the incident channel for Claude, states it directly: "Order matters: read-only routines first; paging last, after the shadow period."

The weekly handoff and the morning sitrep are both labeled read-only, so they belong in the first group. The shadow period is the stage in which the alert-watch routine posts its diagnoses to a review channel instead of the alert's thread and the team grades them daily per `eval/replay.md`. Paging is installed only once that period is over.